**Q: I assumed a screen reader would just read out whatever I put inside my mod's button. A tester says it announces something else. What decides the announced name?**

The `label` prop decides it. For a Claude Code mod's `Button` element with a `children` prop, a screen reader announces the button by `label` in both the Desktop app and the VS Code extension. That holds even in the Desktop app, where the children are what gets drawn on screen.

Set `label` to text that works as the button's name, for example `label: 'Dismiss warning'` on a button whose child is only a symbol. When you don't set `label`, it defaults to the text inside the children, so that button would be announced by its symbol. VS Code also displays `label` in place of the children.